A member whose access is governed by custom roles may have an eligible plan and still be unable to start Claude Code on Anthropic's infrastructure from a browser, an app, or a terminal. The missing piece is the cloud sessions permission, which must belong to one of the member's roles. The fix is to ask an Owner to add it under **Organization settings > Roles**. Plan eligibility is the other condition for Claude Code cloud sessions: Pro, Max, Ultra, or Team, or an Enterprise seat that includes Claude Code.